**`resources` on a session in a self-hosted environment**

`resources` are the items attached to a Claude Managed Agents (beta) session, with types such as `file`, `github_repository` and `memory_store`. A `self_hosted` environment, where tools run in your own container, accepts exactly one of these types: `memory_store`. Attaching a `file` or `github_repository` resource fails with a 400 error:

```
Environment env_... is a self-hosted environment. `resources` are not supported with self-hosted environments.
```

Despite the general wording of the message, memory stores are not covered by this rejection.